**Describing tools to Claude in the LangChain XML agent prompt**

The prompt of the LangChain XML agent in the Claude Cookbook tutorial of March 14, 2024 (Python, langchain 0.1.11) takes its tools as text, so the tool list must first be parsed into a string. Each tool becomes its name, a colon and its description, and newlines join the entries. That text fills the prompt's `tools` variable through `prompt.partial`, and the helper that produces it is `convert_tools`:

```python
def convert_tools(tools):
    return "\n".join([f"{tool.name}: {tool.description}" for tool in tools])

prompt.partial(tools=convert_tools(tools))
```